To compare how several experienced people would answer the same business question, a Claude user can turn to the SuperMe connector. Its marketplace listing says that asking such a question finds the people most experienced with the problem and yields instant perspectives grounded in their work. The listing adds that a user who wants more depth can continue with the whole group or with individual profiles through SuperMe.